# Decision guide: which MCP community group owns a security topic?

Security topics about the Model Context Protocol (MCP) that come up on Discord or GitHub are received by the Security Interest Group (Security IG), which triages them and hands each one to its owner: the Authorization IG (Auth IG), the Transports WG, the Registry WG, the Tool Annotations IG or the SDK maintainers. IG stands for Interest Group and WG for Working Group.

| Topic | Owner | Role of the Security IG |
| - | - | - |
| OAuth flows, scopes, client registration, token handling | Authorization IG and the Working Groups it spawns | Out of scope |
| TLS, mTLS, certificate handling | Transports WG | Out of scope |
| Secrets handling, process isolation and unauthenticated surface area on stdio and other non-HTTP transports | Security IG | In scope |
| Design of the tool annotation model | Tool Annotations IG | Supplies security requirements as input |
| Running and securing the hosted Registry service | Registry WG | Supplies threat input on provenance and publishing |

The two transport rows are easy to confuse. Protecting the wire is Transports WG work, while the Security IG takes the concerns around transports that the MCP HTTP authorization specification does not reach.

Some topics have no single side:

* Token confusion, audience mismatch and SSRF (server-side request forgery) in metadata discovery lie on the boundary with the Authorization IG.
* Trust and sensitivity annotations, covered by the proposal SEP-1913, span the Security IG and the Tool Annotations IG.
* Server identity, provenance and discovery metadata, handled by the Server Card WG and Registry WG, overlap the Security IG's admission and supply-chain concerns.